**Q: After I update an agent through the Claude Managed Agents API, do I just get an "ok" back, or something I can parse?**

You get the agent object itself. A 200 response from the beta Update Agent endpoint (`POST /v1/agents/{agent_id}`) is a `BetaManagedAgentsAgent` with these fields:

- **Identification:** `id` (such as `agent_011CZkYpogX7uDKUyvBTophP`), `type` with the value `"agent"`, and `version`
- **Text fields:** `name`, `description` and `system`
- **Configuration:** `model`, `tools`, `skills`, `mcp_servers`, `multiagent`, `execution_identity` and `metadata`
- **Timestamps:** `created_at`, `updated_at` and `archived_at`

Some values can be null, as `archived_at` and `multiagent` are for the example agent above. For that agent, `model` comes back as an object with `"id": "claude-opus-5-5"`, and `created_at` is `"2026-03-15T10:00:00Z"`.